Having the link to a Claude Tag artifact isn't enough to view it. The page, hosted on claude.ai, stays hidden from anyone who lacks access to the source Slack channel and hasn't received a share. A person in that position can ask to be let in, provided they are signed in to the organization. The decision belongs to a source channel member with a Claude account in the organization, who answers under the **Share** button. The asker starts the process by selecting **Request access**.